`GET /v1/compliance/organizations/{organization_id}/security_posture`, the Compliance API endpoint for Security posture results, returns a `controls` array but no score and no counts, overall or per group. A caller derives the two numbers of the Security posture page's summary line from those entries. The passed number is every entry rated `passed`. The total is every entry rated `passed`, `failed` or `not_attested`, minus those whose `status` is `attestation_not_enabled`. Entries rated `descriptive` belong to neither number.

```python
# Python; `body` is the parsed JSON response
passed = sum(c["rating"] == "passed" for c in body["controls"])
total = sum(
    c["rating"] in ("passed", "failed", "not_attested")
    and c["status"] != "attestation_not_enabled"
    for c in body["controls"]
)
```